# Responsibility matrix for a customer-owned EFS bucket

When several parties touch one bucket, it helps to write down who does what. The table covers customer-owned storage in Enterprise Frontier Safeguards (EFS, currently in beta), which keeps workspace data in a bucket in your cloud account.

| Task | Party |
| --- | --- |
| Create the bucket (Amazon S3 or Google Cloud Storage) | You, in your own cloud account |
| Create the encryption key that encrypts the bucket | You, in the same account, on either provider |
| Supply the setup file for a Claude Platform bucket | The Claude Console, even when you use the Admin API |
| Register, activate, and attach the bucket programmatically on Claude Platform | You, with the Admin API |
| Charge for the customer-owned storage feature | Nobody, because Anthropic sets no fee for it |
| Bill for storage, reads, writes, key operations, and applicable network transfer | Your cloud provider |

Two rows need a comment. On Claude Platform, the Admin API is one of two routes. The other is to create the bucket, its key, and its roles, and then connect them in the Claude Console. The line for key operations means that use of the key you created appears on the provider's bill along with the bucket's own charges.

Claude Platform on AWS places more in your column. There you provide storage for all three data categories: Sealed Safety Data (encrypted prompts, responses, and model reasoning), Transcripts (readable prompt-and-response copies), and Safety Correspondence (Safety Cases, Safety Notices, and your Safety Case Responses). The access policies and audit logging that apply to that data are yours as well.